**The recreate command finished but the proxy never reported listening**

You edited `config/` for a Claude Enterprise MCP tunnel on Docker Compose, recreated the proxy and tunnel client containers, and the printed proxy log has no `mcp-proxy listening` line. The host should stop receiving requests before you troubleshoot, which is done with:

```bash
docker compose stop tunnel-client
```

Fix the problem next. Finally, run the entire original command again: `docker compose stop tunnel-client && docker compose up -d --force-recreate mcp-proxy tunnel-client && sleep 5 && docker compose logs mcp-proxy`.